**Sessions are still writing to the crowded store after a cleanup**

If consolidation has finished and a Claude Managed Agents memory store (beta) is just as close to its 10,000-memory limit, nothing has gone wrong. The condensed content was placed in a different, new store, and the original was left untouched. Relief arrives only after the developer switches sessions over to that output store and archives or deletes the old one. This hand-off is the expected workflow for a dreaming session.